An ad platform's reported results and a CRM's lead count are kept apart in the weekly growth brief from Anthropic's Small Business plugin. Last week's spend, results, and cost per result appear beside the sales trend, labeled as what the platform itself claims, with the lead count from the customer relationship management system placed alongside and never merged in. The platform in question is TikTok Ads, whose paid layer reaches the `marketing-monday` skill by way of the `growth-pulse` skill.